**Q: I keep seeing Google Sheets listed in the Claude marketplace. What does that plugin actually do?**

The Google Sheets plugin in the Claude marketplace connects Google Sheets to Claude so that Claude can read, analyze, and update your spreadsheets. The listing sums it up in one line: "Read, analyze, and update your spreadsheets." Reading covers pulling information out of a sheet, analyzing covers making sense of the data in it, and updating means that Claude can change the spreadsheet itself. You add it through the "Add to Claude" link on the plugin's listing page.